**Q: We only send the Claude API a handful of calls each minute, but every prompt is enormous. Rate limits won't touch us, right?**

They still can, because call count is only half of it. Each Claude API usage tier sets a maximum for two per-minute quantities. RPM, short for requests per minute, counts the calls you make. TPM, short for tokens per minute, counts tokens. A workload of a few very large prompts may sit far below the RPM ceiling while pressing against TPM, and a flood of tiny prompts can do the opposite. Compare your traffic with both figures. The Token Counting API (`POST /v1/messages/count_tokens`) counts the tokens in a message before you send it, which helps with managing rate limits.